**Status on demand compared with the weather report in the On-Call Kit**

Anthropic's On-Call Kit (anthropics/oncall-kit) has two ways to tell a team how things stand.

| | Status on demand | `weather` skill and routine |
|---|---|---|
| Availability | The default | Opt-in install |
| How it starts | Someone asks in the Slack channel | A cycle begins with a fast check of whether a report is due, and exits if it isn't time yet |
| Cadence | Whenever asked | Frequent while a page-severity incident is open, hourly when quiet |
| Content | An answer grounded in the open incident records | One linkable page compiling open incidents, build health, merge-queue stats and deploy lag |

The weather report posts to the channel only when a defined event fires: a new incident, trunk blocked or cleared, a health tier crossed, a change in an incident's status, severity or ETA, or a staleness check-in. It has four moods: sunny (merge freely), partly cloudy (some drag, still moving), overcast (expect delays) and stormy (hold and read the report). An agent that re-investigates and posts on every cycle is explicitly out of scope, and the full design is in `skills/weather/SKILL.md`.

Neither mode changes what the agent may touch. It is read-only toward every system it monitors, with no allowlist to widen, and its only outputs are messages, log entries, the opt-in weather page, proposed PRs and pages. A diagnosis may close with a paste-ready flag-ramp plan or an opened revert PR, but a human executes it, and Claude then verifies that the metric lands back at baseline. A team that wants automated mitigation builds it outside the kit, as a separate system with its own review and its own named owner.